A developer who wants to implement a specific feature with the Zoom Video SDK for Windows can follow the same three steps every time: obtain the singleton (SDK, helpers, session, users), write the delegate that receives event callbacks, and then subscribe and put it to use. The video-sdk/windows skill of the partner-built Zoom plugin, in Anthropic's knowledge-work-plugins repository on GitHub, presents this sequence as universal. It sets the sequence out in the SDK Architecture Pattern, the file it marks as the master document.